Claude Opus 4.6, Cowork, Claude for Excel and Claude for PowerPoint are the four examples of "significant new improvements" that Anthropic named when presenting its on-demand webinar "How to transform work with Claude for Excel and Claude for PowerPoint." Anthropic said that with improvements such as these, Claude had become purpose-built for the workflows that matter most to finance analysts, consultants and many others.